**Producing a proxy credential with a command**

An egress proxy may expect a `Proxy-Authorization` header whose value comes from a script. The Claude Code self-hosted runner, part of the self-hosted environments public beta for Team and Enterprise plans, can run a shell command on each proxy connection, trim what the command prints to stdout, and use that text as the header. This works from Claude Code v2.1.238, and only with `HTTPS_PROXY` or `HTTP_PROXY` set. Nothing runs by default. To turn it on, pass `--proxy-authorization-command <command>` or set `SELF_HOSTED_RUNNER_PROXY_AUTHORIZATION_COMMAND`, and leave out `--proxy-authorization-file`, because the two are mutually exclusive.